The eval-audit-and-sweep skill from Anthropic's "Picking the Right Model" workshop tells Claude not to try reading every task of an eval inline. The harness and grader are code that can be read end to end, but the task set may hold hundreds or thousands of items. The skill therefore splits the task audit into three tiers: Tier 1 runs programmatic checks over the full set, Tier 2 draws a stratified sample for a close read, and Tier 3 uses a per-task LLM auditor.